Two diagnoses run on identical maintenance data should cite identical work orders. To make the cited set "a function of the data," close-out notes are first grouped by exact text, and each group is counted by distinct assets, makes and models, with the result placed in the figures block. Where the asset record has no model column, the model comes from the asset name, and the output says so. The Claude for Manufacturing breakdown-diagnosis skill calls this the template check and requires it on every run, ahead of citing any note.